Owners of a Claude Team or Enterprise organization have no ability to view or edit an individual user's memories. Control over entries about personal subjects, such as health or politics, rests with the member who chose to have them saved. That member can look through the entries, delete them one at a time, or stop new ones from being stored by switching the option off. The opt-in that gives them this control is sensitive topics in memory.